Kwame wants his phone to buzz only when Claude Code is stuck waiting for him to approve a command. His teammate Lin wants that and also any update Claude thinks is worth sending.

Both can get what they want from the two mobile push settings for Claude Code Remote Control, found by running this in the terminal:

```
/config
```

**Push when Claude decides** turns on proactive notifications. **Push when actions required** turns on notifications for permission prompts and questions. Either can be enabled alone, or both together. Kwame enables only **Push when actions required**, and Lin enables both.

The settings take effect while Remote Control is active, with feature-flag fetching on and the Claude app for iOS or Android signed in to the same account and organization, with notification permission accepted.